**When a precise-looking tax total misleads the owner**

An owner short on cash reads the payroll total to judge whether the run will clear, and an error of hundreds can change that judgment. A percentage-of-gross tax estimate can miss by that much while appearing exact:

```
Employer taxes (est. 8.25%)   USD 812.00
Total cash                  USD 10,652.00
```

Anthropic's Small Business plugin marks that output as bad in its payroll-prep skill. Without a connected payroll provider, Claude is instead directed to list employer taxes as not available, show gross wages, and tell the owner to have gross plus their usual employer share in the account.